**Q: My worry with any screen is ending up in the same names as everybody else, and never learning whether the screen was any good. Does Anthropic's idea-generation skill say anything about either problem?**

It addresses both. The idea-generation skill in the anthropics/financial-services repository advises avoiding crowded trades, meaning positions that many investors already hold, and names three things to check: ownership data, short interest (how much of the stock is sold short) and how many analysts cover the name. For the second problem, the skill advises tracking idea hit rates over time. The purpose of that record is to learn which screens and approaches produce the best ideas.